**Which tools actually honor `read_only`?**

*I've always taken "read-only" to mean the OS rejects every write. Before I rely on that for a self-hosted Claude Managed Agents session, which write paths are covered?*

Fewer than you expect. In a self-hosted sandbox (beta), a memory store attached with `access: "read_only"` is guarded locally by two tools, `write` and `edit`, which refuse to change files in the store's directory. Three other paths are not blocked:

* commands run through `bash`
* custom tools you serve from the sandbox
* MCP servers you serve from the sandbox

Any of them can rewrite the downloaded files. The store itself is unaffected, because the worker, which is the process on your host that syncs memory, uploads nothing from a read-only store.